**An error after dialing up a travel planner**

Hoping for better itineraries, a developer raises a trip-planning agent on Claude Sonnet 5.5 to `max` effort, the setting that controls how much the model thinks. To keep replies starting quickly, the request still carries the option that skips up-front thinking:

```text
thinking: {"type": "between_tools"}
```

The request comes back with a 400 error. On Claude Sonnet 5.5, `between_tools` is accepted only at `high` effort or below. At `xhigh` and `max` it isn't accepted, so up-front thinking can't be turned off there.

Those two levels also make thinking and replies much longer, so they are best reserved for work where a quality gain has been measured. The developer can compare itineraries at `high` against `xhigh` or `max` on the team's evals. Without a measured gain, the planner stays at `high` or below, where `between_tools` works.